Effort is a Claude API parameter that governs three things: thinking depth, latency and cost. A level should be picked for each workload. The defaults on the Claude API differ by model:

| Model | Default effort |
| :---- | :---- |
| Claude Sonnet 5.5 | `high` |
| Claude Fable 5.2 | `high` |
| Claude Sonnet 5.6 | `medium` |
| Claude Opus 5.6 | `medium` |
| Claude Haiku 5.5 | `medium` |